**`hello_server.py`: a sample MCP server for tunnel testing**

`hello_server.py` is a minimal Python MCP server for testing MCP tunnels on Claude Platform (research preview). It exposes a single `hello` tool over streamable HTTP on port 9000.

```python
from mcp.server import MCPServer

mcp = MCPServer("hello-server")


@mcp.tool()
def hello(name: str = "world") -> str:
    """Say hello to someone."""
    return f"Hello, {name}!"


if __name__ == "__main__":
    mcp.run(transport="streamable-http", host="0.0.0.0", port=9000, stateless_http=True)
```

To run it beside the tunnel, add a Docker Compose service called `hello-mcp` on the `python:3.13-slim` image, with the command `sh -c "pip install --quiet mcp && python hello_server.py"`.